**If the initiating-coverage skill's company research draft lands between 6,000 and 8,000 words, it counts as done, doesn't it?**

Length alone does not settle it. The success criteria for Task 1 (Company Research) of the initiating-coverage skill, in Anthropic's financial-services repository, do start with the 6,000-8,000 word target and say to verify the word count. Further requirements follow. The document must include all 9 required sections at their target word counts. It must provide substantive analysis rather than just description, use specific examples and quantitative data, and cite all sources properly. A 7,000-word draft that skipped a section or left its sources uncited would therefore fall short.